**Q: New to Claude Code here. A line appears under the banner when I launch it: "Deny rule Bsh matches no tool". Is my rule still blocking anything?**

It isn't blocking the tool you meant. That row, shown below the startup banner in an interactive Claude Code session, names a deny or ask permission rule whose tool name Claude Code doesn't recognize. It repeats the rule as you wrote it:

```text
⚠ Deny rule Bsh matches no tool · check for typos
```

A deny rule written as `Bsh` isn't applied to Bash. Correct the tool name, here `Bash` in place of `Bsh`, using the canonical names in the tools reference. If you can't tell where the rule lives, run `/permissions` and select it. Before v2.1.305, an interactive session printed a longer warning on stderr at startup instead of this row.